**Handling fields that a sublease agreement doesn't state**

A fixed list of fields raises a question: what should Claude write when the document is silent on one of them? A sublease prompt may ask for the security deposit, for example, while the agreement gives no explicit figure. The Claude Cookbook summarization guide answers this in the prompt itself, telling Claude to mark anything not explicitly stated in the document with a set phrase. Its sample output, from a call that uses the default `claude-sonnet-5-5` model of the Python function `guided_sublease_summary`, shows the security deposit marked this way. The phrase is "Not specified".